**How to Write and Record the Operations File in the Clinical Trial Protocol Skill**

Step 4 of the clinical trial protocol skill, part of Anthropic's life-sciences repository, saves its output in files under `waypoints/`. These are the instructions it gives Claude for doing so.

1. Generate Section 8.
2. Generate Section 9, using the results of the sample size calculation.
3. Generate Section 10, then Section 11.
4. Write these four sections, and no others, to a new file, `waypoints/04_protocol_operations.md`.
5. Confirm that the file was created. Joining all protocol sections into one document is deferred to Step 5.
6. Open `waypoints/02_protocol_metadata.json`. Set `step_4_status` to "completed", extend the `sections_completed` array, change `protocol_status` to "sections_complete" (final concatenation is still pending), add a `waypoint_files` object that tracks the section files, and update the notes.

An excerpt of the skill's example metadata shows the result:

```json
{
  "enrollment_target": "[from sample size calculation: adjusted_n_total]",
  "regulatory_pathway": "[IDE or IND]",
  "protocol_status": "sections_complete",
  "waypoint_files": {
    "foundation": "02_protocol_foundation.md",
    "intervention": "03_protocol_intervention.md",
    "operations": "04_protocol_operations.md"
  },
  "step_4_status": "completed"
}
```

The enrollment target is taken from the `adjusted_n_total` value of the sample size calculation. The regulatory pathway is either IDE (Investigational Device Exemption) or IND (Investigational New Drug).

A "sections_complete" status does not mean the protocol is approved. The example notes call it a "DRAFT for planning purposes" and record that it requires biostatistician review, clinical expert review, approval from an Institutional Review Board (IRB), and FDA feedback.